Custom visuals, the diagrams, charts and interactive visuals that Claude draws inline in its responses, are currently in beta. They are available to all Claude users on web and desktop, and they work in both chat and Cowork. The mobile apps are the exception: custom visuals do not render on Claude for iOS or on Claude for Android.